**The "Team" tab and removed members' projects in Claude Team and Enterprise**

The "Team" tab is where a removed member's project appears if that member had shared it with the entire Claude Team or Enterprise organization. Remaining members can view or edit the project from there, and which of the two they can do depends on their permissions. This applies to organization-wide sharing only; a project shared with specific users appears under "Shared with me" for those users instead.